# FAQ: why did ultrareview decline to start?

Ultrareview is the deep cloud code review in Claude Code, launched with `/code-review ultra` and currently a research preview. It inspects the diff before any review work runs and says so when it can't review the change as it stands.

**How big can my change be?**
By default, a branch review accepts up to 500 changed files and 8,000 changed lines. Those values can change, so rely on the refusal message, which states the limits in effect, the size of your diff, and the files with the most changed lines.

**Does a pull request get the same message?**
An oversized pull request is refused too. The message gives its file and line counts and omits the per-file breakdown.

**My diff is small, but the repository is too large to bundle. What now?**
Claude Code prompts you to move to PR mode. If the repository is on `github.com`, push the branch, open a draft PR, and then run `/code-review ultra <PR-number>`.

**Why is there nothing to review?**
The diff against the base is empty. Ultrareview names the branch or commit it used for comparison and the situation you're in. You might be on the base branch with nothing uncommitted, or on a branch whose commits the base already contains. It proposes a fix for that situation, such as switching to your working branch, staging or committing edits, or passing another base.

**I fetched a URL, checked out `FETCH_HEAD`, and was refused. Why?**
That detached HEAD can leave a checkout with no branches or other refs. Claude Code refuses to review such a checkout and suggests that you create a branch first.